The condense_part prompt, used by Anthropic's Clinical Trial Forecast skill to shorten a part of a forecast report, deals with minor stages in its second cutting step. Every stage or subsection that moves the estimate by less than about 2 percentage points is merged into one short subsection called "Stages that are not drivers". That subsection holds 3 to 5 bullets in total, with one sentence per stage giving its value and its swing.